**`pause_turn`: shape of the next request**

`pause_turn` is a `stop_reason` that a Claude API response can carry while a server tool is waiting, meaning its `server_tool_use` or `mcp_tool_use` block has no result block yet. The following request has to finish with that paused response, sent back as an `assistant` message. No user message goes after it. If one is appended, the waiting tool is kept from running and the API answers with `was found without a corresponding ... block`. Deleting the added user message is the fix.